Getting a development environment ready for `ant`, the Claude Platform command-line tool, means installing every required dependency and building the CLI. The contributing guide of anthropics/anthropic-cli covers both needs with two scripts from the repository's `scripts` directory, bootstrap first and lint second:

```sh
$ ./scripts/bootstrap
$ ./scripts/lint
```

After `./scripts/bootstrap` and then `./scripts/lint` have run, the dependencies are in place and `ant` is built.